A plumber is having his van repainted and wants one star rating to print on the side. His business has reviews on both Google and Yelp, so he asks for an overall score.

The review-reputation skill in Anthropic's Small Business plugin tells Claude not to blend averages across platforms. The two sites describe different populations of reviewers, so an average of them is a number that exists nowhere, and an owner may repeat it to a customer or put it on a truck. The skill's gotchas file marks "Your overall rating is 4.2 across 45 reviews" as the bad output. Claude is told to report each platform separately with its review count, as in this example from the file:

> Google: 4.3 (34 reviews), down from 4.6 last quarter.
> Yelp: 4.0 (11 visible). Different reviewer pools — not averaged.